**Comparing the two tracing skills in the DeepEval plugin**

The DeepEval plugin for Claude contains three skills: `deepeval`, `deepeval-otel` and `deepeval-tracing`. The second and third both involve traces and Confident AI, which makes them easy to confuse. According to the plugin's listing in the Claude marketplace, they differ in the kind of tracing they use and in the action they perform.

| | `deepeval-otel` | `deepeval-tracing` |
|---|---|---|
| Action | Exports traces from an AI application | Instruments an AI application |
| Kind of tracing | Raw OpenTelemetry traces | DeepEval's native tracing |
| Result | Traces go to Confident AI's Observatory | The application's behavior is visible in Confident AI |
| Trigger wording | Send OpenTelemetry or OTLP traces/spans | Add DeepEval tracing or `@observe` |

With `deepeval-otel`, the work is an export. The skill moves raw OpenTelemetry traces out of the application and into Confident AI's Observatory, and it is meant to trigger when the user wants to send OpenTelemetry or OTLP (OpenTelemetry Protocol) traces or spans.

With `deepeval-tracing`, the work is instrumentation, meaning that tracing is added to the application itself. Here the tracing is DeepEval's own, and the purpose is to make the application's behavior visible in Confident AI. A user who wants to add DeepEval tracing or `@observe` is the intended trigger.

The type of application does not separate the two skills. Both descriptions name applications such as an LLM (large language model) app, an agent, or a RAG (retrieval-augmented generation) pipeline.